Moving the research analyst of the Chat SDK × Claude Managed Agents quickstart off the browser and onto a different chat platform starts with that platform's app, set up by following the adapter docs for Vercel's Chat SDK (chat-sdk.dev/adapters). Next come the porting notes, titled "Two held streams, no webhooks" and kept in `skill.md`, which together with `CLAUDE.md` also holds the project's design notes. The code change itself is small: a few lines swapped in `src/bot.ts`.